A bioinformatics researcher plans to leave Claude Code cleaning up a pipeline while she teaches a seminar. Her question is practical: if Claude attempts something risky while she's away, does the work stop, continue, or wait for her?

With auto mode, the Claude Code permissions mode Anthropic announced on March 24, 2026 for Claude Sonnet 4.6 and Opus 4.6, the answer depends on a classifier that reviews each tool call before it runs. Actions it deems safe proceed automatically. Risky ones are blocked, and the block redirects Claude to take a different approach. If Claude insists on actions that are continually blocked, a permission prompt to the user is eventually triggered. So the researcher may come back to find progress made on the safe steps, and possibly a prompt waiting for her decision. Anthropic recommends running auto mode in isolated environments.